Ines is writing a rollout review for her retail company, which sets Claude Code policy from the claude.ai admin console. Her manager asks whether a policy delivered from the server can ever fail to hold on a developer's machine.

These are server-managed settings, and Ines should record two limits. First, Claude Code keeps a local cache of them, and a developer's edit to that cache can apply at startup. Second, a developer who runs Claude Code with a Console organization's API key taken from a repository's settings can lose server-managed settings.

To spot-check a machine, she can run `/status` inside the Claude Code CLI in a terminal and read the `Setting sources` line. When Claude Code has selected server-managed settings, from claude.ai or a gateway, the line shows `Enterprise managed settings` with `(remote)`.